**A 404 caused by Plugin ownership**

A 404 when listing a Plugin's installation settings can come from who owns the Plugin. In the Plugins API that Claude Enterprise organizations use, organization-owned Plugins have installation settings, while member-owned Plugins have shares in their place. Passing a member-owned Plugin's ID to the Claude API path `/v1/organizations/plugins/{plugin_id}/installation_settings` with a GET request, the List Plugin Installation Settings operation, therefore returns 404.